**Q: How do I see a plugin's release history in the Claude platform API, or look up just one release?**

Two endpoints in the beta organization Plugins API on the Claude platform handle this. List Plugin Versions gives you a Plugin's versions ordered newest first:

```
GET /v1/organizations/plugins/{plugin_id}/versions
```

Get Plugin Version retrieves a single version. It can fetch a particular version by that version's ID, or it can fetch the Plugin's newest version:

```
GET /v1/organizations/plugins/{plugin_id}/versions/{version}
```